Planning a bot that renews library books through a desktop catalog program, a developer starts drafting a separate schema for every screen action and wonders what to name each one.

The computer use tool on the Claude API makes that unnecessary. It is a client toolset, as is the browser use tool: one entry in `tools` declares a fixed set of member tools whose names, descriptions and input schemas Anthropic defines. Her application runs every call.

```json
{ "type": "computer_toolset_20260801" }
```

The entry takes no `name`, because the dated `type` fixes the member names, and new members arrive only with a new dated `type`. Three fields are optional: `configs`, which adjusts individual members; `cache_control`, which goes on the entry only; and `allowed_callers`, which accepts only `["direct"]`. The browser counterpart is `browser_toolset_20260801`, and neither toolset needs a beta header.